**Briefing: the Catalyst by Zoho plugin for Claude Code**

The name Catalyst by Zoho refers to two things. One is a full-stack serverless cloud platform. The other is that platform's official plugin for Claude Code, which appears under the same name in the Claude plugin marketplace at https://claude.com/marketplace/plugins/catalyst-by-zoho. The listing opens its description with the words "Official Claude Code plugin for Catalyst by Zoho — full-stack serverless cloud platform."

What the plugin brings to Claude Code is a set of components called Skills. The marketplace listing names seven subjects that these Skills cover:

1. All Catalyst services
2. SDKs (software development kits)
3. The CLI (command-line interface)
4. Architecture patterns
5. Pricing
6. Migration guides
7. Zoho MCP tool-based resource management, where MCP stands for Model Context Protocol

These subjects fall into rough groups. The services, SDKs and CLI are things a developer works with directly. Architecture patterns, pricing and migration guides concern how a project is designed, what it costs and how it is moved. The last item concerns managing resources through Zoho MCP tools.

The breadth of this coverage, including the statement that the Skills reach "all services," is a claim made by the plugin's own marketplace listing.